**Locating the model ID, effort and speed in an agent response**

To see which model ID a Claude Managed Agents agent on Amazon Bedrock has, look one level down in the JSON. The example response of the beta Archive Agent endpoint gives `us.anthropic.claude-sonnet-5-5` under `id`, `{"type": "low"}` under `effort` and `"standard"` under `speed`, and it also includes an `inference_geo` field. All four are nested inside the agent's `model` object, and the values are samples.